A white-label quiz generator keeps a lookup table of which model to use on each customer's cloud whenever a request includes a fixed reasoning allowance. The table has grown messy, and the developer would like to shrink it to one row.

Claude Haiku 4.5 makes that possible. For extended thinking, the legacy Messages API setting that uses `budget_tokens`, it is marked available on all eight listed platforms: the Claude API, Amazon Bedrock, Amazon Bedrock (bedrock-runtime), Claude Platform on AWS, Claude Models on Google Cloud in both Anthropic managed and Google managed forms, and Microsoft Foundry hosted on Azure or on Anthropic.

On Amazon Bedrock and on Microsoft Foundry hosted on Azure, it is also the only model listed. One exception remains: Managed Agents does not let a developer set a budget, and on Claude 4.5 models it applies a fixed one itself. The feature is deprecated overall.